`auth.md` is a reference file of the `build-mcp-server` skill in the mcp-server-dev plugin, part of Anthropic's claude-plugins-official GitHub repository. What it says about the status of the CIMD and DCR auth flows rests on the MCP spec dated 2025-11-25. The plugin's `versions.md` tracks this as a version-sensitive claim, locates it at lines 20, 24 and 41 of `auth.md`, and gives 2026-03 as the date it was last verified.